Security issues and bugs land under "Critical findings", possible code improvements appear as "Suggestions", and the strengths of the code are recorded as "Positive feedback". This three-level arrangement by severity is how reviews are organized in CodeRabbit, the AI-powered code review plugin for Claude Code, as described in its listing in the Claude marketplace.